Hana, an analyst, types her work email into claude.ai one morning and gets a screen with two buttons. Her deskmate types his and goes directly to the company login. Neither account is broken.

Their company uses split domains, a beta for parent organizations enrolled in centralized management, on Enterprise plans and Claude Platform. It lets one email domain sign in through more than one identity provider, meaning a company SSO application.

Anyone offered two or more of the domain's providers sees "Choose your identity provider" after entering an email address, with one button per provider, labeled with its name. Hana picks the one she uses. The screen appears on claude.ai, platform.claude.com and admin.claude.com, and Claude Desktop and Claude Mobile show the same choice. Her deskmate is offered only one provider, so he goes straight to it with no choice to make.